# Annotated Commit History: Bringing the Anthropic Provider into a Terraform Repository

Four commits introduced the Anthropic Terraform provider for Claude API resources. Each message records the reason for its change.

**Commit 1: Declare the provider in the root**

```hcl
terraform {
  required_providers {
    anthropic = {
      source  = "anthropics/anthropic"
      version = "~> 0.3.0"
    }
  }
}
```

> Treat `~> 0.3.0` as a starting value and replace it with the newest minor version on the Terraform Registry. The provider is a beta release, so breaking changes are expected.

**Commit 2: Pass the organization in from the environment**

```hcl
variable "organization_id" {
  type = string
}

provider "anthropic" {
  organization_id = var.organization_id
}
```

> The Claude API requires `organization_id`, and the provider block is the only place that sets it. The pipeline fills the variable through `TF_VAR_organization_id`.

**Commit 3: Add the agents module**

> Argument names come from each resource's page on the Terraform Registry. The `docs/resources/` directory of the `anthropics/terraform-provider-anthropic` repository on GitHub is the other place to find them, and working configurations sit in its `examples/` directory.

**Commit 4: Fix `terraform init` for the new module**

```hcl
terraform {
  required_providers {
    anthropic = {
      source = "anthropics/anthropic"
    }
  }
}
```

> Commit 3 left this entry out of the module, so `terraform init` tried `hashicorp/anthropic` and stopped. Every module that uses the provider repeats the entry. `version` is omitted because it belongs in the root.